Adding a plugin without setting up yet another login became possible for supported plugins through a beta feature described in the Claude changelog on December 16, 2026. Users can rely on their Claude account both to sign up for such a plugin and to sign in to it, which leaves one less login to manage. Anthropic published the entry under the title "Sign in to plugins with your Claude account", and the feature is called signing in with Claude.